Three parts describe the architecture of Claude Managed Agents in brief: a persistent event log, which is the session; a sandbox, which acts as the hands; and the model together with its harness, which form the brain. The launch-your-agent example bank offers this summary as a quick way to explain the product to a founder. It draws the framing from Anthropic's engineering post titled "Scaling Managed Agents: decoupling the brain from the hands".